A lone engineer at a voice-notes startup gets a workspace update rejected and wants to know what to check before trying again. The startup offers Enterprise Frontier Safeguards (EFS) to its customers on Claude Platform.

Anthropic refuses EFS workspace changes in three situations, and each has its own fix:

1. **The Compliance API is off**, and the change turns on EFS or turns off Anthropic Human Review. Turn on the Compliance API.
2. **The target is the Default Workspace**, and the change turns on EFS or turns off Human Review. Use a different workspace.
3. **Human Review is still on**, and the change attaches a bucket or key. With the Admin API, send one request that sets both storage fields, attaching the bucket and turning off Human Review together.

The engineer compares the rejected change against these three cases and finds that the update was aimed at the Default Workspace.